**Test plan for a conversation builder that uses Claude prompt caching (Python SDK)**

The function under test prepares the `messages` list for the Claude Messages API. It stores history without cache markers and adds one explicit breakpoint, a `cache_control` field on a content block, to each new user message.

```python
def build_messages(history, user_text):
    return history + [{
        "role": "user",
        "content": [{
            "type": "text",
            "text": user_text,
            "cache_control": {"type": "ephemeral"},
        }],
    }]
```

**Test 1: marker position.** Assert that the last block of the last message carries `cache_control` on each turn. This placement caches the conversation step by step, with the system picking the longest previously cached sequence of blocks by itself.

**Test 2: no leftover markers in history.** Assert that blocks marked on earlier turns come back unmarked. They do not need marking again. A request that arrives within 5 minutes reads them from the cache anyway, and that read refreshes their lifetime.

**Test 3: usage split.** Send two consecutive turns through `client.messages.create` less than 5 minutes apart and inspect `response.usage.model_dump_json()` on the second. A correct setup reports:

- the conversation through the previous turn in `cache_read_input_tokens`
- the newly added assistant and user turns in `cache_creation_input_tokens`
- a minimal `input_tokens` count for the new user message

**Test 4: corrections are appended.** Simulate a user who revises something said three turns ago, and assert that the revision arrives as a new message with the stored history unaltered. This matters on Claude models with preserved thinking, where a request that edits earlier content and also sends thinking blocks back can fail with a 400 error. On those models, changes made during a conversation belong in a new message.